**Q: What happens to a Claude reminder if Claude Desktop on 3P is closed when it's due? And is there a cap on them?**

A reminder that comes due while Claude Desktop on third-party (3P) is closed isn't lost. The app sends it the next time it opens. For example, if you quit the app in the evening and a reminder comes due overnight, it is sent when you open the app in the morning.

There is a cap per task. After 100 reminders in a row with no message from you, Claude can't set another reminder in that task. Reminders, which Claude sets at your request or for itself, are available in tasks in the Claude tab in version 20.12914.0 or later.